**The organization object in `data`**

Each object in the `data` array of `GET /v1/compliance/organizations` (the Claude API's Compliance API) describes one organization. `created_at` is the creation time as an RFC 3339 string, `name` is the organization name, and `uuid` is its unique identifier in UUID format. A fourth field, `organization_type`, gives the kind of organization and is optional.

```json
{
  "created_at": "2025-03-12T18:22:41.123456+00:00",
  "name": "Acme Corp",
  "uuid": "a1b2c3d4-e5f6-4789-a012-3456789abcde",
  "organization_type": "claude_enterprise"
}
```